**Commands and scheduled agents in the Corporate Counsel Plugin: a comparison**

The Corporate Counsel Plugin (`corporate-legal`) in Anthropic's claude-for-legal repository divides its work between two kinds of component, which differ in what starts them.

| | Interactive command | Scheduled agent |
|---|---|---|
| Starts when | The user invokes it | Its schedule comes round |
| Meant for | Time spent working a matter | What moves while the user isn't looking |
| Example | `/corporate-legal:closing-checklist` | dataroom-watcher |

The agent that the plugin's README lists is dataroom-watcher, which belongs to the M&A module and has a default cadence of weekly. It watches the virtual data room (VDR), where a deal's documents are uploaded, for new uploads. It flags the uploads that match high-priority categories, and it runs closing checklist status.

The closing checklist is where the two kinds of component meet. It shows what is blocking a closing and the critical path. It initializes from the purchase agreement, then updates itself as diligence surfaces consents that are required. A lawyer can call it up at any time:

```
/corporate-legal:closing-checklist
```

Between those calls, dataroom-watcher runs the checklist's status on its own schedule.

Of the three integrations that ship with the plugin, Box is the one for data room and document management. Slack lets the plugin search messages, read channels and find discussions, and Google Drive lets it search, read and fetch documents. Features that use these services require MCP servers configured in the user's environment, which are not bundled with the plugin. Without them the plugin falls back to file output, such as tracker files written to disk.